**Will a human ever actually try my connector's tools, or is directory review all automated?**

A reviewer may try them. For an MCP connector submitted to Anthropic's directory of plugins and connectors, the default path is an automatic scan for policy compliance followed by approval as a Community connector. Anthropic may, however, escalate the listing to Verified review. In Verified review, a reviewer tests each of the connector's tools against the connector pre-submission checklist. Every tool that your remote MCP server exposes is therefore in scope, so work through that checklist tool by tool. Escalation is Anthropic's decision, and there is no separate application for the Verified label on a listing.